"Run the script" and "read it as reference" are the two treatments that an Agent Skill's instructions can request for a bundled script on Claude Platform. The first is the most common and is phrased like "Run `analyze_form.py` to extract fields". The second suits complex logic and is phrased like "See `analyze_form.py` for the field extraction algorithm". Both sentences name the same file, so the wording around the file name has to make clear which one the author wants from Claude.